`updated_deployment.budget.max_list_cost.amount` reads back the per-run cap after a Python SDK update to a Claude Managed Agents (beta) scheduled deployment. Here `deployment` is an existing deployment and `client` is the SDK client:

```python
updated_deployment = client.beta.deployments.update(
    deployment.id,
    budget={
        "type": "limit",
        "max_list_cost": {"amount": "2000", "currency": "USD"},
    },
)
print(updated_deployment.budget.max_list_cost.amount)  # 2000
```

The printed `2000` is in cents and stands for $20. It limits each run separately and applies to runs started after the update.